**I thought the Python Claude Agent SDK could only talk to Claude through a local subprocess. Is there any way to run it over a remote connection?**

There is. The SDK provides `Transport`, an abstract base class for custom transport implementations. You subclass it to communicate with the Claude process over a channel of your own, such as a remote connection in place of a local subprocess.

```python
from claude_agent_sdk import Transport
```

The `query()` function has an optional `transport` parameter that accepts such an object.

Consider the maintenance cost before committing. `Transport` is a low-level internal API, and its interface may change in future releases. If that happens, your custom implementation has to be updated to match the new interface.